# Configuration review: a Bedrock model list for Claude Desktop on 3P

An administrator submits two drafts of a Claude Desktop on 3P configuration for Amazon Bedrock, both authenticated with a bearer token. The stated goal is a tidy model picker with all inference-profile IDs on the `us.` prefix.

| Draft | `inferenceModels` | Other settings |
| - | - | - |
| A | unset | none |
| B | `us.anthropic.claude-sonnet-5` and one provisioned-throughput ARN | `maxEffort`, `defaultModelEffort` |

**Draft A misses the goal.** Auto-discovery works with a bearer token, but nothing restricts the prefix. Consider a session on a `us.` profile whose sub-agent asks for the tier alias `opus`. If the account lists no `us.` profile for that model, the sub-agent uses another profile for it, and the prefix changes. The remedy is a list that contains IDs of one prefix only, whether `us.` or `eu.`. With such a list, a sub-agent is limited to a listed ID or the model of its session.

**Draft B has a valid ARN but no label.** Provisioned-throughput ARNs are accepted in `inferenceModels`, as are application-inference-profile ARNs. Without a `labelOverride`, though, users see the raw ARN in the picker. Pair the ARN with a `labelOverride` to show a readable name.

**Draft B also omits `behavesAs`.** Set `behavesAs` to the Claude model that sits behind the ARN. Doing so makes `maxEffort` and `defaultModelEffort` apply to the model. It has a second effect that the administrator should expect: sessions on the ARN assume the context window of the model named in `behavesAs`.

**Verdict.** Keep draft B, and add `labelOverride` and `behavesAs` for the ARN.